The `Added` confirmation printed by Claude Code's `claude mcp add` for a local MCP (Model Context Protocol) server reports only that the entry was saved. It doesn't show that the startup command runs, so follow it with a connection check:

```bash
claude mcp list
```

With an `npx`-based server such as Playwright, the first check can read `✘ Failed to connect` while the package is downloading. Wait a moment and run it again; the status becomes `✔ Connected` after the download finishes. If the failure persists through a couple of retries, the connection needs troubleshooting.